**`GOOGLE_APPLICATION_CREDENTIALS` in Claude Code on Agent Platform**

`GOOGLE_APPLICATION_CREDENTIALS` is the environment variable that holds the path of your credential configuration file when Claude Code authenticates to Google Cloud's Agent Platform (formerly Vertex AI) with X.509 certificate-based Workload Identity Federation. Claude Code uses standard Google Cloud authentication, and it supports this certificate-based federation through the same Application Default Credentials chain. Set the variable to the file's path to use it.